**Questions and answers for someone considering a move to Claude**

These answers follow what Anthropic states about Claude's memory import on claude.com/import-memory.

**I have spent months teaching another AI how I work. Do I lose that?**
Anthropic's position is that such context shouldn't vanish when a person tries something new. It offers memory import for this situation and says that Claude can import what matters, with the aim that a first conversation "feels like your hundredth."

**How long does the import take?**
Under a minute, by Anthropic's account.

**What do I actually have to do?**
There are two actions. You paste a prompt provided by Anthropic into a chat with any AI provider. Then you copy the results of that chat into Claude's memory settings, and Claude updates its memory.

**Can I check what Claude remembers?**
Yes. Anthropic says that Claude lets you see and edit everything it remembers.

**Will context from one project mix with another?**
According to Anthropic, Claude holds project context apart so that nothing bleeds together.

**Does Claude's memory consist only of what I import?**
The page also says that Claude learns your preferences across conversations.

**Must I import before I try Claude?**
Anthropic describes a different order. You can try Claude on the free plan and import your memory once you are ready.